**Our Claude Enterprise MCP tunnel is already at the tunnel client limit. Can a Helm rollout shut the old pod down before the new one comes up?**

Yes, and that order is the one to use if you must run at the tunnel client limit on Helm. Put a `strategy` block under the `gateway` key that already exists in `values.yaml`:

```yaml
gateway:
  strategy:
    type: RollingUpdate
    rollingUpdate: {maxSurge: 0, maxUnavailable: 1}
```

Apply the change afterward. From then on, a rollout stops an old pod before it starts a new one.

Check your replica count first. With this strategy and a single replica, the cluster has no connection while a rollout runs. If the replacement pod can't connect, the cluster remains disconnected.